**Q: My coworker hit submit on our vendor-linked EFS application before going on leave. No word from Anthropic since. Keep waiting?**

Look at the application's page in the Verification Portal, Anthropic's site for applying to programs. A submitted Enterprise Frontier Safeguards (EFS, in beta) application shows **In review**. If that's what you see, waiting is reasonable, since Anthropic's review can take several weeks.

The other possibility is that your coworker got a message, in place of **In review**, saying the organization isn't eligible yet. In that case the portal never sent the application. Nothing is with Anthropic for review and no decision will follow, so there's nothing to wait for.